**Cache breakpoints downstream of a stripped thinking block**

Cache breakpoints let a thinking block (Claude's reasoning) be cached as part of the content before them, since the block can't carry `cache_control` itself. They don't protect it from stripping. On Claude Haiku 4.5, a user message that isn't a tool result removes earlier thinking, and the prompt cache misses from the first removed block, even with a breakpoint on a later `tool_result` or on the new user text. That default also covers Claude Sonnet 4.5, Claude Opus 4.1, Claude Opus 4 and Claude Sonnet 4 on platforms that still serve them.